**Is it wasteful to query Claude's analytics before a cost review? I could just ballpark token use from our prompts.**

Query it if you hold a credential. Calls to the Usage and Cost Analytics API are report reads: no model runs, and no tokens are consumed. Real numbers are preferred over an estimate of where tokens go, so estimating from code is the fallback when you lack access.

The care goes into writing the queries. The API has date limits, pages its rows, and follows specific rules for empty results. All three affect how each request should be built and how its response should be interpreted, so learn them before sending the first query.